# Timeline: how long coding agents can work

This timeline follows Trend 3, "Long-running agents build complete systems," in Anthropic's 2026 Agentic Coding Trends Report. The first two stages describe the past as the report tells it, and the third is a prediction.

**Early agents: a few minutes at most.** The work consisted of one-shot tasks: "fix this bug, write this function, generate this test."

**Late 2025: several hours.** Increasingly adept AI agents were producing full feature sets.

**2026 (predicted): days at a time.** Agents will build entire applications and systems. Human intervention will be minimal and will concentrate on strategic oversight at key decision points.

## What the predicted stage involves

The report expects task horizons, meaning the length of time an agent works autonomously, to expand from minutes to days or weeks, with periodic human checkpoints. A long-running agent is expected to plan, iterate and refine across dozens of work sessions. Along the way it adapts to discoveries, recovers from failures and keeps a coherent state throughout a complex project.

Economic effects are part of the forecast. Projects that were formerly non-viable become feasible once agents can work autonomously for extended periods. Technical debt that piled up for years because no one had time for it gets systematically eliminated as agents work through backlogs. Entrepreneurs are predicted to move from an idea to a deployed application in days instead of months.

## When humans step in

Trend 4, "Human oversight scales through intelligent collaboration," addresses the human side of longer runs. It says that perhaps the most valuable capability developments in 2026 will be agents learning when to ask for help, by flagging uncertainty and elevating decisions with potential business impact, so that humans step in only when required. The report frames this as making human attention count where it matters most, and not as removing humans from the process.